`quote-build`, the skill that consumes the intake form in the claude-for-manufacturing plugin, determines approval by reading the form's `bid_decision_state` field (`draft`, `confirmed` or `declined`). Under the intake form contract it does not infer approval from context. A form that is still in `draft` gets quoted only if the estimator says so in the run, and in that case the quote records that it proceeded on an unconfirmed recommendation.